**I cut my plugin's skill descriptions to a few words to save tokens. No downside, surely?**

There can be one. In a Claude Code plugin, a skill's description does two things. It counts toward the always-on cost, the tokens the plugin adds to every session where it is enabled, and it is also the text Claude matches a request against. Trimming it lowers the cost, but a shorter description can stop the skill from triggering.

So test after you trim. In the plugin's eval suite, check triggering with a `tool_used: Skill` grader. You can also rerun `claude plugin details` with the plugin's name in your shell to see the new always-on estimate and weigh the saving against the eval results.